**A progressive path through the Claude Agent SDK**

Learning to go from a basic agent to a multi-agent system involves several layers. Readers meet the Python interfaces `query()`, `ClaudeSDKClient` and `ClaudeAgentOptions`, and use tools ranging from WebSearch to Model Context Protocol (MCP) servers, with MCP serving to reach external systems. They also coordinate specialized subagents and apply hooks to track compliance and keep audit trails. Anthropic teaches this material cumulatively, with every recipe extending its predecessor, in the claude-cookbooks series that its Claude Agent SDK README calls the foundations sequence.